**When Claude Code skips a marketplace plugin's own file**

Claude Code skips a marketplace plugin's own file when it can't establish that the file lies within the plugin. For a plugin in a local marketplace, lying within that marketplace also counts. A skipped `SKILL.md` at the plugin root is reported under `skills`, a skipped `monitors/monitors.json` under `monitors`, and a skipped `hooks/hooks.json` under `hooks`. For example, a `hooks/hooks.json` resolving to `/home/user/dotfiles/hooks.json`, outside both directories, is left out. The report gives the file's full path and uses the wording "path escapes plugin directory".